**What does the Python SDK hand back after a custom skill upload, and where do I find the ID on it?**

The call `client.skills.create` returns a skill object. Its `id` attribute holds the `skill_*` identifier, and `latest_version_id` identifies the latest version. This script uploads a local directory called `example_skill`, which contains a `SKILL.md` file, and prints both values:

```python
import anthropic
from anthropic.lib import files_from_dir

client = anthropic.Anthropic()

skill = client.skills.create(
    files=files_from_dir("example_skill"),
)

print(skill.id)
print(skill.latest_version_id)
```

The `files_from_dir` helper, imported from `anthropic.lib`, supplies the `files` argument from the directory path. Put `skill.id` into the `skill_id` field when you attach the skill to an agent in Claude Managed Agents, which is in beta.